`orders` and `shipping` are two of the six subagents in the support-desk example of anthropics/single-agent-loop-kit, and the example's answer key gives them a joint verdict: `merge` (then fold). Shipping cannot work without the tracking id that orders returns, a dependency planted in `app/prompts/shipping.md`. Both prompts are only a few lines long with almost no procedure. The synthetic traces back this up, since shipping runs right after orders every time it runs, in 96 of 200 traces, for a coupling of 100%.